**The `caller` field on `tool_use` blocks**

`caller` appears on every `tool_use` block in a Claude API response and indicates how the tool was called. A direct call, which is traditional tool use, carries only a type:

```json
"caller": { "type": "direct" }
```

A programmatic call is one that Claude's code makes from a code execution container, using programmatic tool calling with code execution tool version `code_execution_20260120` or later. Its `caller` has a type and a `tool_id`:

```json
"caller": {
  "type": "code_execution_20260120",
  "tool_id": "srvtoolu_abc123"
}
```